**Must a person approve every draft the support agent saves?**

Not in the Claude Managed Agents (beta) support-agent example. Saving a draft with `write` touches only files in the sandbox. Fetching a page with `web_fetch` reaches only the help center, since the tool carries `"allowed_domains": ["help.example.com"]`. Even if a customer words a ticket to push the agent toward these tools, those are the only outcomes available. Holding each call for a person with `always_ask` is unnecessary here, so both tools use the `auto` permission policy, which lets the server allow, deny or pause a call.